A developer who writes programming tutorials has a model grade generated answers with one line: "Which response is better?" After moving to a newer grading model, her scores shifted although the answers were unchanged.

The audit checklist in the eval-audit-and-sweep skill (Anthropic's cwc-workshops repository, "Picking the Right Model" workshop) explains why. A prompt like that leaves the criteria to the judge's priors and makes scores drift across judge versions. The checklist recommends a concrete rubric, a list of specific and checkable properties, and offers two sample questions: "Does the response include a runnable code block? Does it cite the requested source?" Such a rubric is more stable and easier to calibrate. The checklist also prefers a separate, independent LLM call for each property, so she would ask about the code block and the citation in different calls.